`/create-docker-mcp-tunnel` is a command provided by MCP Tunnels, a Claude marketplace plugin for connecting Claude to a private MCP server through an Anthropic MCP tunnel. The command drives the Docker Compose quickstart for such a tunnel, and it does so end to end. It is written as follows:

```
/create-docker-mcp-tunnel
```